**One course for prompting through production patterns**

Developers who want broad coverage of the Claude API in a single course, from prompting and tool use to RAG, agents, the Model Context Protocol (MCP), and patterns for production, should plan on around 9 hours of study. That time is spread over 67 lessons, with 8 quizzes. It is the longest of the three recommended starting courses for Claude Platform, and Claude Academy calls it Building with the Claude API.